Someone inherits a screenplay feedback tool whose prompts were tuned years ago on Claude Opus 4 and Claude Opus 4.1, and asks where those models can still be reached. Both are retired, with platform exceptions. Claude Opus 4.1 remains on Claude Models on Google Cloud (Google managed) and on Bedrock. Claude Opus 4 has one exception only: Claude Models on Google Cloud (Google managed).

Their specifications match each other. Each has a 200K-token context window, a max output of 32K tokens, and a base price of $15 per million input tokens and $75 per million output tokens.

For comparison, Claude Opus 5.6 costs $4 input and $20 output per million tokens, with 1M tokens of context and 128K of output. The Model deprecations page lists retirement dates, and the migration guides explain moving to a newer model.